About 20% is the rise, since July, in the proportion of video sessions that end in a completed work, according to Anthropic's customer story on Runway. To count as finished, a session's result has to include several shots together with voice, music or an edit. The sessions counted are those in Runway Agent, the product in which Claude plans a piece from a user's brief and directs 60+ media models to produce it.